Unlinking a phone number is a request made to Claude's Support team, and it detaches the number from an old Claude account. It is needed if you want to use the same phone number to verify a new Claude account. Make the request in the message to Support where you cc the old account's email address, asking that the number be unlinked from that old account.